You added `mcp.example.com:443` to `mcp.allowed_hostnames` for workload authorization grants (the beta feature that gets agents OAuth tokens), yet after a restart your self-hosted Claude Managed Agents server doesn't log the list from your file. Look at the server's environment: a variable there overrides the file's list even when its value is empty, and it has to be changed as well. Its name is `CMA_MCP__ALLOWED_HOSTNAMES`.